**Four mistaken beliefs about Claude tool calls that look unfinished**

Each belief below concerns Claude Messages API requests without Resumable Messages (beta). A server tool, such as web search, is run by the API. A client tool is run by your code.

**"A truncated tool call always shows up as the last block."** Without strict tools, checking `response.content[-1]` works: if `stop_reason` is `"max_tokens"` and that block's `type` is `"tool_use"`, resend the same `messages` and `tools` with a larger limit, such as `max_tokens=4096`. Strict tools break the assumption, since the response can omit the call that was cut off. With them, every `max_tokens` stop warrants a retry at a higher limit.

**"A flag tells me when a server tool hasn't run."** No such flag exists. A waiting call is simply a `server_tool_use` or `mcp_tool_use` block that lacks a result block. Once the tool has run, a result block such as `web_search_tool_result` points back to it by carrying the call's `id` in `tool_use_id`.

**"Every call in the response needs a `tool_result` from me."** Only client `tool_use` blocks do, one result apiece. The waiting server call gets nothing, because the API runs it when it picks Claude's unfinished turn back up. Your user message contains those `tool_result` blocks and no other content.

**"I can slip a new instruction in after my results."** While a server tool is waiting, content after the `tool_result` blocks ends Claude's turn, and the request is rejected with a 400 `invalid_request_error`. Hold the instruction until a response arrives whose `stop_reason` is neither `tool_use` nor `pause_turn` (the value returned when a server-tool loop hits its iteration limit). At that point, append it to the same `messages` list as a new user message.